**Q: Does every MCP server have its own setup routine in Claude Code, or is there a general pattern?**

There's a general pattern, and it holds for any Model Context Protocol (MCP) server. Register it with `claude mcp add`, confirm the connection with `claude mcp list`, and then use it in a session. Cleaning up afterward with `claude mcp remove` is optional.

With the hosted Claude Code documentation server, the sequence looks like this:

```bash
claude mcp add --transport http claude-code-docs https://code.claude.com/docs/mcp
claude mcp list
claude
# optional, once you're done experimenting:
claude mcp remove claude-code-docs
```

The one variation to expect is that some servers insert an extra step, such as signing in through a browser. The documentation server needs no sign-in.